**Q: Our Claude Fable 5.2 bill and response times are both higher than I'd like on the easy jobs. Since thinking stays on regardless, am I stuck?**

You still have a lever: the effort parameter. Adaptive thinking on Claude Fable 5.2 (`claude-fable-5-2`) can't be disabled, but effort steers it, and effort is the control for three things: thinking depth, latency and cost. On the Claude API, the default effort for this model is `high`, so jobs that never set it run at that level. Anthropic's advice is to choose a level for each workload, which means your easy jobs and your hard jobs don't have to share one setting. Actual latency also depends on prompt length and output length.